A Customer.io password is never handled by Claude when a user links the two. The user instead signs in through OAuth and, while connecting, selects the accounts, the workspaces, and the permission scopes. That is the sign-in arrangement of the Customer.io connector, the Claude marketplace integration for working in Customer.io workspaces.